**I run receivables, not the close. My understanding is that BlackLine covers collections and disputes too. Correct?**

Correct, going by BlackLine's Claude Marketplace listing, which includes optimizing invoice-to-cash operations among its capabilities. Four areas are named as being streamlined: collections, cash application, credit and risk management, and dispute resolution. BlackLine states the aims as improving working capital, accelerating cash flow and reducing days sales outstanding, a measure of how long it takes to collect payment after a sale. This is the "cash" end of the listing's tagline, "Audit-ready AI for every finance and accounting process, from close to cash."